**How should I lay out the cache folder for skills that my host pulls from MCP servers? I was going to mirror the URI path.**

Mirroring the URI alone is not sufficient. The Model Context Protocol (MCP) Skills Extension proposal (SEP-2640, Final status, created 2026-04-23) says any path where a host materializes skill content, whether a cache directory or a virtual mount, MUST encode the server identity as well as the skill's `uri`.

Skill URIs are scoped to their server, so two servers can each serve an unrelated Agent Skill at `skill://refunds/SKILL.md`. With the server identity in the path, those skills land at distinct locations instead of colliding. The originating server can also be recovered from the path later, which is what lets the host meet the proposal's durable-origin security requirement.